"Leave them all out" is a complete answer when several holdings fail to resolve in a portfolio analytics platform's security search. The advisor sees one combined list of the `ambiguous` and `none` positions, with individual values and their total, instead of a question per position, and may name a proxy for any of them. Analytics proceed on the remaining holdings, with the total visibly adjusted and every exclusion named in the Data Note. The `/pre-meeting` skill of Anthropic's Claude for Financial Advisors plugin defines this handling and says it does not produce a partial or made-up book.